**Error: `sandbox_apply: Operation not permitted`**

Shell commands in a Claude Desktop on 3P Code session on macOS can fail with this error when the organization's corporate launcher, the program that starts Claude Code, already runs it inside its own sandbox such as a `sandbox-exec` profile while Claude Code's sandbox is still on. The fix is `"sandbox": { "enabled": false }` in the device's Claude Code managed settings. Consider its reach first: it covers all Claude Code sessions on that Mac, confinement of shell commands then rests on the organization's sandbox alone, and any session that skips the launcher is left unsandboxed.